**Three teams feed one RAG app. Do we need conventions for search result fields?**

*One team sends full URLs as `source`, another sends internal IDs, and a third reuses the site name as every `title`. The Claude API accepts it all.*

Agree on a standard anyway. The `source` field of a `search_result` block allows a URL or an identifier, but an application should use a consistent source format throughout. Titles should accurately reflect each result's content, so a pricing page gets "Pricing Plans" rather than the site name. Keep formatting uniform as well. Citations return the `source` and `title` you provided, so uneven inputs become uneven references in your interface. A shared builder function for the blocks is one way to enforce all three.